Devon works on a company network with a TLS-inspecting proxy, and IT handed him a certificate file to trust. He wants the Claude Code extension in VS Code to accept that certificate for the requests it makes itself.

Claude Code 2.1.307 (October 21, 2026) changed the extension in two ways that matter here. First, the extension's own requests and its voice dictation began filtering their trusted certificates the same way the Claude Code CLI does. Second, the extension's own requests began trusting the file named by `NODE_EXTRA_CA_CERTS`, whether that variable is set in the environment or in user settings. Devon points `NODE_EXTRA_CA_CERTS` at IT's file in either place. The release listed that extra trust for the extension's own requests; for dictation it listed only the filtering.